A team lead learns that automated changes will soon land in her service without her review, and she asks what has to be in place first.

Spotify faced this when it started automating pull requests (PRs). Niklas Gustavsson, Spotify's Chief Architect and VP of Engineering, said on Office Hours with Boris Cherny that expectations had to change: most of these changes would be auto-merged without the owning team ever seeing the PR. That required much better test automation, so all of Spotify's software could survive automated changes.

The investment carried forward. Gustavsson said Spotify can now throw agents at the code and use the same verification it already had. Spotify is still improving test automation, which he called one of the most important aspects of making agents effective and of feeling comfortable letting them work on its source code.